On Enterprise plans, the "Cowork in the cloud" setting enables Claude Cowork on the web and mobile once an Owner turns it on; it is off by default. The setting by itself covers users on a built-in role. Users on a custom role need something more: they must also have the Cowork in the cloud capability before Claude Cowork is available to them on web and mobile.